A garden center's branding is green, and its owner, who has a Canva Pro account, worries that a batch of feed posts will come back in the wrong colors.

According to the social-content-engine skill in Anthropic's small-business plugin, Canva Pro/Teams users have no brand-template API access. If Claude guesses a template by name and gets it wrong, the owner receives designs in the wrong colors or fonts and has to redo them manually in Canva. The skill therefore tells Claude not to auto-select, but to list candidates from the owner's library and ask:

```
I found 3 templates in your Canva library that could work for feed posts:
1. Square Post - Blue  (last edited March 2026)
2. Summer Promo - Green  (last edited April 2026)
3. Product Feature Card  (last edited Jan 2026)

Which one should I use?
```